**I lead several campaign owners and each one reports differently. How can I standardize this in Cowork?**

Customize one skill and share it. `/performance-report` is the reporting skill in the Marketing plugin for Claude Cowork, and once you've edited it with your feedback, it carries your KPI definitions, your deck template and your artifact layout (the layout of the shared, refreshable output that stakeholders open by link). Share that customized skill with your teammates, and every campaign owner reports the same way. Leadership then reads one consistent recap, whichever program it came from. To do the customizing, ask Cowork in a task to edit the `/performance-report` skill with your feedback.